The IT group at an architecture firm has a deployment script that changes which add-ons Claude loads in the project teams' Slack channels. To remember what happened, the script appends a line to a text file after each run. The maintainer wonders whether the platform notes these changes itself.

It does. The script updates plugins on a Claude Tag Bundle, the object that gives Claude tools in attached Slack channels and workspaces, and a change to a Bundle's plugins records a Claude Tag Activity Feed event. The updates go through the Claude Tag API, which is in beta and available to Claude Enterprise organizations only.

To learn which event a plugin change produces, the maintainer looks it up among the Claude Tag Activity Feed events. That record matters here because an update has real effects: added plugins run code, and a running session can be ended and replaced.